# Questions from a developer with a public client who wants PAR

These answers cover Sign in with Claude, which is a Beta Service. Its endpoints, parameters and behavior can change.

**What would a pushed authorization request give me?**
A pushed authorization request (PAR) keeps the sign-in values out of the browser. They go directly to `auth.claude.com`, which returns a short-lived `request_uri`. After that, the client ID and the `request_uri` are all that the browser carries.

**The usual request includes a client assertion, and I don't have one. What do I send?**
A client assertion is a short-lived JWT that an identity provider issues, and a public client has none. Drop both `client_assertion_type` and `client_assertion`, and send the other eight fields.

**What does the call look like in Python?**
No SDK covers `auth.claude.com`, so the call uses `httpx`, with authlib for the code challenge. `CLIENT_ID` and `REDIRECT_URI` hold your app's client ID and redirect URI.

```python
import secrets
import httpx
from authlib.oauth2.rfc7636 import create_s256_code_challenge

state = secrets.token_urlsafe(32)
nonce = secrets.token_urlsafe(32)
code_verifier = secrets.token_urlsafe(64)
code_challenge = create_s256_code_challenge(code_verifier)

response = httpx.post(
    "https://auth.claude.com/v1/oauth/par",
    json={
        "response_type": "code",
        "client_id": CLIENT_ID,
        "redirect_uri": REDIRECT_URI,
        "scope": "openid email",
        "state": state,
        "nonce": nonce,
        "code_challenge": code_challenge,
        "code_challenge_method": "S256",
    },
)
response.raise_for_status()  # on an error, do not redirect the browser
```

**Is the body form data or JSON?**
It is JSON, sent with `POST`, which is why the code passes `json=`.

**Can I generate the random values once at startup?**
No. Run the four generating lines on each click, so that every sign-in has its own `state`, `nonce`, code verifier and code challenge.